Niteshift, the cloud agent platform listed in the Claude Marketplace, lets teams automate routine engineering work. The kinds of work it names are bug fixes, feature requests and performance optimizations. According to Niteshift, a team sets up the automations once, and the routine work is then removed from its engineering backlog.